Someone who must show Anthropic that they are 18 or over to keep using Claude has several possible routes, although the options available may vary. Taking a selfie is the route called facial age estimation. Photographing and uploading an ID is ID verification. Sharing a verified "over 18" attribute is done from Yoti's Digital ID app, for people who already have it.